Buyer sourcing, as Anthropic's case study on the investment bank OffDeal describes it, is the mergers and acquisitions task of finding the right 300 to 400 potential acquirers among millions of companies and tens of thousands of private equity firms. An experienced banker would typically use roughly 10 different approaches. They range from checking past deal activity to scanning company websites for active acquisition mandates and current portfolio investments. The banker works across all of them at once and uses findings from one to refine another.